**Q: Does every step of a Claude agent workflow have to run on the same model?**

It doesn't. Task decomposition is a model routing pattern for agents on the Claude API: split the task into pieces and assign each piece to the cheapest model that can handle it. Planning and judgment tend to warrant a bigger model. Once the plan exists, execution is often mechanical enough for Haiku, and sometimes it is deterministic enough to need no model at all. In an insurance claims workflow from the Claude Cookbook cost optimization guide (August 9, 2026), Haiku subagents gather the facts of a claim and one Sonnet call makes the recommendation. Decomposition avoids paying a top-tier rate for easy steps while keeping a stronger model on the decision.